**The `piiMask` setting in the Zoom Cobrowse SDK**

`piiMask` is the part of the Zoom Cobrowse SDK settings object that hides form fields from the support agent, as shown in the Form Completion Assistant use case of the partner-built Zoom plugin (Anthropic's knowledge-work-plugins repository). It holds two keys in that pattern: `maskType`, set to `"custom_input"`, and `maskCssSelectors`, a string of CSS selectors naming the fields to mask.

```javascript
const settings = {
  piiMask: {
    maskType: "custom_input",
    maskCssSelectors: ".pii-mask, .sensitive, [data-private]"
  }
};
```